The **Server-side Auto mode checks** setting has no effect in Claude Desktop on 3P when Amazon Bedrock is the provider. An administrator who follows "Test Auto mode checks on one device", the procedure that confirms the provider reviews Claude's actions, skips every instruction about this setting. Where the test's results table says to check a gateway, the administrator checks the proxy set with a base URL key, if the deployment uses one.